An engineer at a furniture retailer wants a second server behind the connection that links claude.ai to the company's inventory tools. A colleague built that connection a long time ago, and the engineer isn't sure whether it dates from the early trial period.

The connection is an MCP tunnel in Claude Enterprise, and its page in claude.ai answers the question. A research preview tunnel has a page with any one of these signs:

- It shows a **Beta** badge.
- It shows **Beta token**.
- It has no **Connect tokens** section.

If one of them applies, the engineer reads the guidance titled "Upgrading from research preview" first. That step comes before adding another install, meaning a further copy of the tunnel stack on a separate cluster or host that serves the same tunnel.